**Token-economy evidence: direction, not magnitude**

Token-economy evidence is measured or reported data showing that smarter Claude model tiers spend fewer tokens per task. An eval-driven cost search reads it as a direction only. Two limits keep it from serving as a magnitude. The size of the saving depends on the workload regime and on the pair of models being compared, and the economies measured so far are single-draw readings. The cost-plausibility screen still consults this evidence: a sign that a tier closes its price gap in the workload's regime keeps that tier in the grid.